**Q: Finance wants a cap on what Claude spends in Slack, and they'd like to know which channels cost the most. I've been hunting around the Claude Tag admin page. Am I in the wrong place?**

Yes, spending controls are on a different page. Go to the Usage page, under Organization settings › Usage. For Claude Tag, which is Claude working in your team's Slack channels, that page holds the organization spend limit, the per-channel limits and the per-channel spend breakdown. The organization limit is the monthly ceiling finance is asking for, and the breakdown shows what each channel has spent. An Owner is the one who changes these settings, so involve an Owner if you aren't one.